`"updates"` is the value of `thinking.display` that turns on progress updates in the Claude Messages API. Progress updates are brief notes that Claude writes between tool calls about what it found and what it does next. The feature is in beta on select models, including Claude Opus 5.5, and each request must send the beta header `thinking-display-updates-2026-08-18`. With the Python SDK:

```python
client = anthropic.Anthropic()

response = client.beta.messages.create(
    model="claude-opus-5-5",
    max_tokens=16000,
    thinking={"type": "adaptive", "display": "updates"},
    betas=["thinking-display-updates-2026-08-18"],
    messages=[{"role": "user", "content": "Logins fail after an hour. Find out why."}],
)
```

A real agent request also lists its `tools`, since the notes accompany tool calls.